Every new client at a translation agency gets a Slack channel, and someone sets Claude up there by hand, adjusts it, and removes it when the contract ends. A developer wants that whole cycle in version control.

The Terraform resource `anthropic_beta_claude_tag_slack_channel` covers it. It manages a Claude Tag channel's setup, its settings and its removal. The provider uses the Claude Tag API, which is in beta and available to Claude Enterprise organizations only.

The resource identifies the channel through its `slack` argument, which takes Slack's own workspace ID and channel ID. The Terraform Registry docs for `anthropics/anthropic` list the resource's arguments. `settings` is required as well.

Removal deserves care. Destroying the resource removes the channel from Claude Tag, including its sessions and memory, and that can't be undone. Changing the `slack` argument also destroys the resource, and the plan fails while `deletion_protection` is `true`.